A publisher's managing editor has two plugins for staff who use claude.ai and Cowork. A brainstorming helper should be waiting for everyone on day one, though writers who dislike it may switch it off. The house style plugin has to run for every person without exception.

As an Owner of a Claude Team or Enterprise organization, he gives each plugin a different availability under **Default access**, in the plugin's row menu on the **Inventory** tab or **Plugins** page of **Organization settings**. **Installed by default** suits the brainstorming helper, because the plugin is already installed for every member and members can turn it off. Some menus label that value **Added by default**. **Required** suits the house style plugin: it is installed and always on, and members can't turn it off or remove it.